# Anatomy of one crowded `user` message (Claude async tools)

In a data-cleaning assistant on the Claude Messages API, a `dedupe_records` call (`toolu_41`) is running, and the application is holding Claude's `wait` call (`toolu_42`), meaning that it hasn't answered yet. The user types a question just as the job reports progress. A user message ends the hold, and the application sends this:

```json
{ "role": "user", "content": [
  { "type": "tool_result", "tool_use_id": "toolu_42",
    "content": "A result arrived. If a message from the user follows that you have not answered and it needs a tool call, make that call now. Otherwise write your reply in a response with no call, even if you can only say that the work is still running. Do not call wait in that response." },
  { "type": "tool_result", "tool_use_id": "toolu_41", "status": "running",
    "content": "Job dd-5: 60% scanned, still running." },
  { "type": "text", "text": "How far along is it?" }
] }
```

**Block 1, the wait answer.** It is an ordinary result, and a running result isn't allowed here. It opens with `A result arrived.`, Anthropic's recommended text when the message holds a late result. A progress update qualifies just as a final one does. The API doesn't check this wording, which tells Claude how the wait ended. After one space comes the instruction that Anthropic recommends when the user interrupts a hold and a call stays running.

**Block 2, the late result.** It travels in the same message as the wait answer. The call accepts it only because its first result had `status: "running"`. A first result with `completed`, `failed` or no `status` would have ended the call, even if its `content` said "in progress".

**Block 3, the user's text.** It goes last, after every late result.